**Adding the Prior Auth Review sample skill for an organization**

The Prior Auth Review sample skill is added for an organization in Claude.ai by an Organization Owner on a Team or Enterprise plan. The Owner opens the organization's skills and plugins, selects the add button at the top, and uploads the skill zip file. By this point the Owner has reviewed and edited the skill and confirmed in Organization settings that skills and code execution are both on.